The `headers()` method belongs to `AnthropicServiceException`, the class that the Anthropic Java SDK's exceptions for Claude API error responses all extend. Calling it on a caught exception exposes the headers that arrived with the error response. From there, `values(...)` takes a header name and returns that header's values. Its result is a list, not a single value. This example prints the list for `retry-after`, with `params` standing for a `MessageCreateParams`.

```java
try {
    client.messages().create(params);
} catch (AnthropicServiceException e) {
    System.out.println(e.headers().values("retry-after"));
}
```